`issuer_url` on an Anthropic federation issuer takes the URL of the Okta custom authorization server when a service app federates to the Claude API through Workload Identity Federation. That URL follows the pattern `https://<your-domain>.okta.com/oauth2/<auth-server-id>`, and for Okta's built-in default server the path is `/oauth2/default`. Okta places the same issuer URL in the `iss` claim of the access tokens that it gives the service app through `client_credentials`. One example value is:

```json
"issuer_url": "https://acme.okta.com/oauth2/aus1a2b3c4d5e6f7g8h9"
```